**Q: I read that the Claude Code Migration Kit's Python-to-TypeScript test port matched the original even in its bugs. Is that right?**

A: Yes, in one deliberate check. Run 1 (2026-06-10) ported toml 0.10.2 fully to TypeScript. The port was clean under strict tsc, the TypeScript compiler, and passed smoke and round-trip tests. A parity referee then compared it with the live Python original across 12 scenarios, and the run notes report 12/12 byte-identical after JSON normalization. The matches included error messages with their line/column positions. They also included one bug-for-bug fidelity check: both implementations emit the same defective output for embedded control characters, as the kit's BUG(port) rule for reproducing upstream defects requires.